During a key-rotation mishap at a parcel-locker company, Anthropic could not use the company's encryption key for a stretch. The developer wanted to see who had done what on Claude Platform and expected those records to be tied to the same key.

They aren't. With customer-managed encryption keys (CMEK), Claude Platform keeps the Activity Feed, audit logs, and telemetry network traffic such as OpenTelemetry under Anthropic's key. This is deliberate: it lets a customer maintain compliance even if the customer's key can't be used.

The settings of an OpenTelemetry destination are under Anthropic's key too, including the destination's name, endpoint URLs, and request headers. Request header values are write-only and never returned in API responses, so a developer who needs a header value later has to keep it elsewhere.